`bypassPermissions` mode in Claude Code skips most checks, not all of them. Claude Code keeps a list of actions that no permission mode auto-approves, and in this mode each of them ends in a prompt or a denial by default. The denies for Remove-Item in PowerShell also apply. Two things loosen this: you can turn off the prompt for dangerous `rm` commands, and the sandbox's auto-allow mode can approve some removals in inline scripts.